An agent's ID stays constant when its behaviour is edited, and the edit is published as version 2. Participants observe this on Claude Managed Agents by asking Claude Code to make the commander agent end every answer with a one-line status for an exec, then opening a new session and repeating their question. The exercise is the optional step in Part 1 of Ship Your First Managed Agent, one of Anthropic's Code with Claude workshops.